A video editing assistant lists its export tool from the start, marked as deferred, expecting it to stay out of reach until the project finishes rendering. The model finds it early and tries to call it.

The request includes the Claude API's tool search tool, and search can find and call a tool marked `defer_loading: true`. With search present, deferring a tool does not keep it from being used, so an unavailable tool should be absent from `tools` altogether.

On the turn the export becomes available, append it with `defer_loading: true` and send a `tool_addition` block in a `role: "system"` message following a user message, using the beta `mid-conversation-tool-changes-2026-07-01`. On models with preserved thinking, such as Claude Fable 5.2, this leaves earlier `thinking` blocks valid, because a deferred tool nothing has referenced yet is outside the prefix the API compares.